**No key rotation needed for the pilot**

Before a pilot launch, the lead developer of a property management app drafted a weekend plan to reissue every Claude credential. A new lease-summarizing feature needs its own workspace, and he feared that creating one would disturb the tenant chatbot and maintenance triage service already in production.

He can drop the plan. On Claude Platform, adding a workspace leaves the existing workspaces untouched, and their Developer API keys stay as they are.

The pilot needs that separation because it will use Enterprise Frontier Safeguards (EFS), a beta offering of Zero Data Retention for eligible organizations. Once in effect, EFS applies to every request to every model in its workspace. Only the lease feature needs to send the new workspace's Developer API key or workspace ID; the chatbot and triage service keep their current keys. EFS also requires a storage bucket that the organization owns.